# Briefing: The Performance Step and the Benchmark Warning

**Context.** Claude for Financial Advisors is a plugin from Anthropic for Claude Cowork, made up of ready-to-run workflows that reach a firm's live data through third-party connectors. It is a reference implementation, provided AS IS and not actively maintained. In its `portfolio-rebalance-review` skill, performance comes first, followed in order by drift, analytics, model mapping, rebalance prep and the rebalance rationale memo. A current-against-proposed comparison is produced on the advisor's request.

**What the advisor supplies.** A client or household name is the one required input. Three things are optional: the accounts to include, the model portfolio or IPS (investment policy statement) targets when these are not on file, and a choice between analysis only and full rebalance prep.

**What Step 1 requests.** Claude queries the household's connected portfolio platform for five groups of data:

- accounts, with market values and registrations (taxable, IRA, Roth, 401k, trust);
- holdings, with quantity, market value, cost basis and unrealized gain/loss;
- QTD/YTD/1yr/3yr performance against the assigned benchmark, net of fees;
- the assigned model/target allocation and cash balances;
- recent flows, namely contributions, distributions and RMD (required minimum distribution) status.

**The benchmark warning.** The skill cautions that a platform's benchmark fields can hold a plausible return for an asset-class index in place of the household's assigned benchmark, which it describes as "a real figure answering a different question". Claude may present a benchmark return as the household's only when the data ties it to that household or account. A performance report stating the household's benchmark meets this condition, and a bare benchmark field returned for a position or an index does not. Without that tie, Claude either names what the return is measured against or labels the comparison "— pending assigned benchmark".